Hannah is writing a history essay and has an AI-generated paragraph about trade routes that sounds confident. She has heard she should "stay in control" when using AI but cannot say what that looks like in practice.

Lesson 5 of Claude Academy's AI Fluency for Students course breaks being "the human in the loop," the person who steers an AI interaction, into three actions:

- You decide what to ask.
- You evaluate whether AI outputs make sense.
- You bring your values to every interaction.

Applied to her essay, Hannah first chooses the question herself, based on the argument she wants to make. Next she checks the paragraph against her readings to see whether it holds up. Finally she asks whether using it this way fits what she cares about, such as doing honest work, before any of it goes into her draft.